**Q: Which Plugins API filter returns Anthropic's own plugins? I want one on several Claude Tag Bundles.**

None does, because the Plugins API doesn't list plugins that Anthropic published. You can discover the `plugin_` ID by comparing two reads of a Bundle, the object that gives Claude tools in Slack:

1. Choose a Bundle that should run the plugin, and read its plugins through the Claude Tag API.
2. In claude.ai, add the plugin to that Bundle.
3. Read the Bundle's plugins again. The new entry in `plugin_ids` is the ID.

That ID also works with other Bundles, so one lookup serves all of them. The Claude Tag API is a beta available to Claude Enterprise organizations only.